How many instruction packs has the language school uploaded for its conversation-practice agent, and how often has the Portuguese one been revised? A developer asked both questions by the head teacher first tries answering them with a single request.

They are questions at different scopes, and Claude Platform's Skills API has a list operation for each. The packs are custom skills used with Claude Managed Agents, and their revisions are versions.

```
GET /v1/skills                  List Skills
GET /v1/skills/{id}/versions    List Versions
```

The first call lists skills, which answers the question about packs. The second lists the versions that belong to one skill, chosen by `{id}`, which answers the question about revisions. For the Portuguese pack, the developer puts its skill ID in the path, for example `GET /v1/skills/skill_abc123/versions`. Revision counts for other packs take the same call with each pack's own ID.